# PeakVI and Single-Cell Chromatin Accessibility

PeakVI is a deep generative model for single-cell ATAC-seq (scATAC-seq) data, and the scvi-tools library provides it as `scvi.model.PEAKVI`. Anthropic's knowledge-work-plugins GitHub repository documents its use in `atac_peakvi.md`, a reference file in the scvi-tools skill of the Bio-Research plugin. The file covers three uses of the model: dimensionality reduction, batch correction and differential accessibility.

The input is a peak-cell matrix, with cells as observations and peaks as variables. PeakVI models binary accessibility, meaning that a peak in a given cell is treated as either open or closed. For that reason, a matrix that is not already binary is binarized before training, so that every value above zero becomes 1:

```python
adata.X = (adata.X > 0).astype(np.float32)
print(f"Unique values: {np.unique(adata.X.data)}")
```

The second line prints the stored values as a check that the conversion worked.

Besides modeling open and closed peaks, PeakVI handles batch effects, supplies a latent representation of the cells for clustering, and enables differential accessibility analysis. That last capability compares two groups of cells. The method `differential_accessibility` takes the name of a grouping column in `groupby` and the two labels to contrast in `group1` and `group2`. The groups may be clusters:

```python
da_results = model.differential_accessibility(
    groupby='leiden',
    group1='0',
    group2='1'
)
```

They may also be experimental conditions, as in a call with `groupby='condition'`, `group1='treated'` and `group2='control'`.